Grace, a product marketer at an e-bike maker, keeps two windows open when she plans a quarter: her company's internal notes in one and public market figures in the other. Matching the two is manual work, and she suspects she misses links between them.

Research, the Claude feature that dives deep across connected tools and online sources and returns a cited report, can do that matching. Its reach depends on what is connected. When Grace has multiple integrations connected to Claude, Research has more context to draw on, which allows Claude to cross-reference her internal knowledge with external market data. So she connects the tools that hold her team's information first, then runs Research on her benchmarking question and allows a few minutes for the report.